A plugin in Claude Cowork is a single package that bundles skills, connectors and sub-agents. Its purpose is to customize how Claude works for your role, your team and your company. Adding a plugin saves it to your Claude account, and for that reason it is not limited to Cowork: the same plugin also works in chat and in Claude Code. Cowork itself is available on paid plans (Pro, Max, Ultra, Team and Enterprise).